When a Claude Fable 5 build runs for a long time, you can have its work tested against the specification repeatedly while it is still being built. Separate subagents with a fresh context tend to do this better than self-critique. A two-sentence self-verification instruction in the prompt asks for this behavior, with bracketed placeholders for your chosen interval:

```text
Establish a method for checking your own work at an interval of [X] as you build. Run this every [X interval], verifying your work with subagents against the specification.
```